The QuickDesign CLI skill, published as `quickdesign` in the anthropics/claude-plugins-community repository, forbids Claude from picking silently between a spoken and a silent UGC (creator-style) video. When a request is as open as "UGC video", "promo video" or "ad video", Claude calls `AskUserQuestion`, the tool that shows the user a structured list of options. The two options are a spoken video, offered with a draft hook of 4-8 words, and a silent video with text overlaid in post-production. Claude recommends whichever one fits the user's brief better.